Out of curiosity, a developer behind a museum's audio-guide agent opens the Terraform state file on her laptop and finds the agent's entire system prompt there, readable word for word. Nothing is broken. The Anthropic Terraform provider (`anthropics/anthropic`, in beta) manages Claude Managed Agents resources, and Terraform's state, its record of what it manages, keeps three things as plain text: system prompts, memory content and inline skill files.

Her next step is to move the state into a backend that is both encrypted and access-controlled, since whoever can read the state can read all of that text.

Secrets need separate handling. The provider takes them through write-only arguments, recognizable by names that end in `_wo`, and that is where a token or password belongs. Write-only secrets require Terraform 1.11 or later.